Suppose an MCP server already works with a self-hosted Claude Managed Agents deployment through Keycloak, and the team now introduces one more agent and one more scope. The realm isn't rebuilt, because it is set up a single time per MCP server. What the Keycloak administrator repeats are the steps for adding a scope and the steps for adding an agent, one pass for each newcomer. Throughout this work on accepting workload authorization grants, a default that no step mentions must be kept.